**Claude Models on Google Cloud (Google managed): family breakdown**

Claude Models on Google Cloud (Google managed) offers adaptive thinking, Claude's per-request choice of whether and how long to reason, through the Messages API on 17 models.

| Family | Versions | Count |
| --- | --- | --- |
| Claude Fable | 5.2, 5.1, 5 | 3 |
| Claude Mythos | 5.2, 5.1, 5 | 3 |
| Claude Opus | 5.6, 5.5, 5, 4.8, 4.7, 4.6 | 6 |
| Claude Sonnet | 5.6, 5.5, 5, 4.6 | 4 |
| Claude Haiku | 5.5 | 1 |